**Q: Does it matter whether I sign in before or after clicking Claude Console links during EFS setup?**

Sign in first. A Claude Console link opens in whichever Anthropic organization your browser is signed in to at that moment, so the sign-in decides where you land. For Enterprise Frontier Safeguards (EFS, in beta) on Claude Platform on AWS, open the AWS Console, go to the **Claude Platform on AWS** service page, select **Admin**, and click **Sign in**. That gives you the Admin role in the Claude Console, which EFS setup requires. Follow links to pages such as Workspaces or Data retention only after that.